A vineyard's general manager, an Owner in its Claude Enterprise organization, wants cellar staff to query barrel records from claude.ai. The engineer has deployed an MCP tunnel and sent her a URL and authentication settings, and she needs to know where they go.

She adds a custom connector:

1. In claude.ai, go to **Organization settings > Connectors** and click **Add** or **Add connector**.
2. Select the custom connector option, and select **Web** if the dialog asks for a type.
3. Enter the connector URL, check or enter the name, and choose the authentication settings.
4. Leave **Tunnel OAuth configuration** off and click **Add**.

An exception applies if the OAuth authorization server is inside the network or its source-IP allowlist blocks Anthropic. With no route for it on the tunnel, setting up OAuth sign-in replaces these steps. With a route and no split metadata, setting the **Tunnel OAuth configuration** replaces them.